Two safeguards govern changes made through the Toffu plugin for Claude. One concerns spending: each time a stored proposal is applied, server-side budget limits apply to it. The other concerns permission: no writes are possible at the outset, and they stay disabled until someone with the role of workspace owner or admin enables them. The setting that person switches on inside Toffu is called MCP write access.